**A tester pasted an enormous document into our app. The Claude request failed, yet my "prompt too long" banner, wired to `.contextSizeExceeded`, never appeared. Why?**

That case is narrower than its name suggests. In Claude for Foundation Models, the beta Swift package for Apple's Foundation Models framework (OS 27 betas), `LanguageModelError.contextSizeExceeded` is thrown in two situations only: the request is larger than the API's size limit (HTTP 413), or the request is invalid and the error message includes the word `context`.

The error you usually get for an overlong prompt is not mapped to that case. It reaches your app as an error type the package doesn't make public, so no cast will match it. Add a general `catch` after your `LanguageModelError` clause and read `localizedDescription` there to see the API's message.